**What decides the outcome of a complex image task**

Evaluating fire risk from a satellite photo involves several separate judgments, including tree density, overhanging branches and access for emergency vehicles. A one-line request for an overall assessment is the approach to avoid for work of this kind. The text sent with the image should instead lead Claude through particular steps of the analysis. The Claude Academy course "Claude with Amazon Bedrock" identifies this kind of detailed, structured prompt as what makes complex visual analysis with Claude's vision capabilities succeed.